**Job finished while Claude is waiting: what do I send?**

*Claude called `wait`, my async test run is now done. One request or two?*

One. With async tools on the Messages API (Claude Opus 4.8 and newer models), Claude calls the wait tool when it has nothing else to do or say until a slow tool's result arrives. Once the work completes, add a single `user` message holding two `tool_result` blocks. The answer to the `wait` call goes first, and the outcome of the slow call follows:

```json
{ "role": "user", "content": [
  { "type": "tool_result", "tool_use_id": "toolu_02", "content": "A result arrived." },
  { "type": "tool_result", "tool_use_id": "toolu_01", "content": "227 passed, 1 failed: test_login" }
] }
```

Here `toolu_02` is the `wait` call and `toolu_01` is the test run that you first answered with `status: "running"`.